Keeping a CRM record current after a sales call, without what Anthropic calls "an evening of data entry," starts from the Gong or Fireflies transcript. Claude fills four structured fields (use case, competition, decision process, and risks) and also writes next steps and a follow-up email. The rep still does the reviewing and sending. The command for this is:

```
/sales:call-summary
```